**BlackRock Advisor Center: an overview of the plugin**

BlackRock Advisor Center is a plugin listed in the Claude marketplace. It supplies BlackRock Advisor Center 360° skills, and those skills do their work using Advisor Center MCP tools. Its listing names seven areas of coverage: AC360 capability routing, guided benchmark selection, guided portfolio building, portfolio observations and opportunities, wealth projections, portfolio review, and capital gains and tax analysis.

Each area corresponds to one skill, a named unit of the plugin that comes with a description of the requests it should handle. The seven skills are:

1. `ac360-capability-router`
2. `guided-benchmark-selection`
3. `guided-portfolio-builder`
4. `portfolio-observations-and-opportunities`
5. `portfolio-review`
6. `tax-and-capital-gains-analysis`
7. `wealth-projections`

Two of these skills are described partly in terms of requests that cannot be fulfilled. The first, `ac360-capability-router`, routes Advisor Center workflow requests in two situations: when the request belongs in the web experience, and when no other loaded skill or direct tool can complete it. Asking to open the tax evaluator or to run a tax analysis are examples of requests it is meant for.

The second, `wealth-projections`, is an explanatory skill. It explains modeled performance, projected wealth, methodology and advisory-fee treatment, and its scope also extends to unsupported performance or projection requests. It is used when someone asks to show modeled performance or to project wealth.